**My product blurbs from Claude overshoot the "exactly 40 words" I ask for. Am I doing something wrong?**

The unit is working against you. LLMs count tokens instead of words, so an exact word count or a word count limit is a less effective instruction than a limit in sentences or paragraphs. Try something like this in your prompt:

```
Write a product blurb in 2 sentences. Be concise.
```

Asking directly is a sound approach in general: when Claude's output is longer than you want, tell it to be concise or to reduce its verbosity. Shorter output also helps latency on the Claude API, because the model has fewer tokens to generate.